CodeRabbit is a code review platform that is powered by Claude and listed in the Claude Marketplace. Its listing describes the product as "the collaborative AI platform for software engineering teams that need to understand, validate, and trust AI-generated code at scale." The stated aim is to help those engineering teams turn AI-generated code into production-ready software.